**Will Claude Tag credential events in the Activity Feed show the secret, or the paths a credential covers?**

Neither appears. No credential event (such as `ccr_agent_proxy_credential_updated`) and no rule event (such as `ccr_agent_proxy_rule_updated`) holds a secret. A rule here is a domain entry, or the hosts and paths that get a Bundle credential.

These events also leave out the text of path prefixes and path patterns. Created and updated rule events have `path_pattern_count`, which is a number, but comparing events won't reveal an edit to path text. For the current text, read the domain entry or the credential; a read-only credential's paths appear only in claude.ai. The Claude Tag API is in beta for Claude Enterprise organizations only.